After finding that `message._request_id` worked well, the maintainer of a crossword clue generator reasoned that the underscore meant little in this library. He began importing a helper from another module whose name also started with `_`.

That reasoning doesn't carry over. The Anthropic Python SDK treats properties, methods and modules with an `_` prefix as private unless they are documented otherwise. `_request_id` happens to be one of the documented exceptions: it is public despite its name, and it holds the value of the `request-id` response header on most returned objects, such as the result of `client.messages.create()`.

So the crossword project can keep this line:

```python
print(message._request_id)
```

The underscore-prefixed import is a different case. Unless Anthropic documents that name as public, it is private, and the clue generator should use the SDK's public interface in its place.